A longer summary is acceptable when the extra words hold required information. Savings come from elsewhere: anything outside the six must-keep categories is kept concise, and the model's own reasoning and explanations may be reduced to their conclusions or products, provided no required item disappears. The user's contributions are preserved carefully and near their original wording. This budget, phrased as "Be complete on these even at the cost of length; keep everything else concise," belongs to the client-side compaction instruction recommended on Claude Platform when a developer's code summarizes a Claude Fable 5.1 conversation.